Extended thinking, the feature that lets Claude reason before it answers, significantly improves Claude's ability to handle complex tasks accurately. It carries two trade-offs, according to the Claude Academy course "Claude with Google Cloud's Vertex AI". Every token generated during the thinking phase is charged, and the added processing time raises response latency. The feature belongs in an application only when the improved intelligence justifies the extra cost and the longer wait.